**Q: To be thorough, we plan to run a feature risk assessment from the Product Counsel Plugin on every launch. That's how it's meant to be used, right?**

No, the plugin's own guidance points the other way. In Anthropic's claude-for-legal Product Counsel Plugin, the feature-risk-assessment skill is a deep dive on one issue, for cases when a launch review isn't enough. The plugin's README says it is "for the 10% of launches that need depth" and adds: "Most don't — don't generate paperwork." By that estimate, most launches have no need for the deeper assessment, so it should be kept for the single issue that a launch review can't cover adequately.